A freelance engineer has inherited a booking service from a client, along with the OpenAPI spec that describes its API. He wants to know whether that spec has weaknesses and, if it does, how to get them repaired without working through each one by hand.

The 42Crunch API Security Testing plugin for Claude Code addresses this kind of job. According to its listing in the Claude marketplace, it does three things. It automatically audits OpenAPI specs. It detects vulnerabilities aligned with the OWASP API Security risks, and the listing names BOLA and BFLA among them. It also applies AI-powered fixes.

For the engineer, those three claims match his question in order: the audit examines the spec he was handed, detection surfaces the vulnerabilities, and the fixes deal with what was found, all from inside Claude Code.